# Glossary: terms for attached memory in Claude Managed Agents

**Memory store (beta).** A workspace-scoped set of text documents that lets an agent carry information from one session to another.

**Mount.** The directory through which an attached store appears in the session's sandbox. Every store gets its own, placed under `/mnt/memory/`. Amazon Bedrock has no such directory; agents there use memory tools that the service runs.

**Slug.** The filesystem-safe directory name derived from a store's display name. Letters are lowercased, and each stretch of non-alphanumeric characters collapses into a single hyphen. "Demo Memory" yields `/mnt/memory/demo-memory/`.

**Parent directory.** `/mnt/memory/` itself, which the sandbox mounts read-only. A write beneath it fails unless it falls inside a store's mount path.

**`mount_path`.** The field on a session's memory-store resource that holds the exact directory. Java and PHP call it `mountPath`, while C# and Go call it `MountPath`. Reading this value is the recommended way to learn the location, in preference to computing the slug.

**Mount description.** A brief note inserted into the system prompt automatically for each attached store. It tells the agent the display name, mount path, access mode, store `description` and any `instructions`.

**`instructions`.** Optional guidance on how to use a store in one particular session, at most 4,096 characters long.

**Self-hosted environment.** An environment whose sessions take `memory_store` resources and no other kind, attached just as for cloud sessions. Its store directories are local copies synced by a worker. Self-hosted sessions can't use memory stores on Claude Platform on AWS or on Claude Models on Google Cloud (Anthropic managed).